**Background processes left by `bash` calls**

A background process left behind by a `bash` call has three properties in a Claude Managed Agents cloud environment with async tools. It does not keep the session in the `running` status. It can outlive an interrupt. It can also stop when the sandbox goes a few minutes without receiving any calls, so its survival is not assured either.